Halfway through an afternoon session, game developer Ingrid edits two files in a shared tooling folder that she attached when she launched Claude Code with `--add-dir ../studio-tools`. One is a `SKILL.md` file, and the other is an agent file. She wants to know why the agent still behaves as it did before her change.

Claude Code treats the three folders of an added directory differently:

| Folder in `../studio-tools` | Watched? |
| :- | :- |
| `.claude/skills/` | Yes |
| `.claude/commands/` | No |
| `.claude/agents/` | No |

For a directory passed with `--add-dir` at launch, Claude Code watches `.claude/skills/`, where skills (folders of instructions built around `SKILL.md`) are stored. It doesn't watch the commands or agents folders. Ingrid has to restart the session after changing a file in either of those two.